The token budgets of context awareness count image tokens along with everything else they measure. Context awareness, available only on Claude Sonnet 4.5 and Claude Haiku 4.5, is the automatic mechanism by which the Claude API reports context capacity to the model: the 200k-token total in the system prompt of every request, and the remaining capacity after each tool call. Images are part of those figures. Claude Sonnet 4.5 is retired on Anthropic-operated platforms, and partner-operated platforms set their own retirement schedules.